**Claude Code and git**

Claude Code supports git operations, which is how it integrates with version control. Git is a version control system that tracks changes to the files in a repository. This support is one of several ways Claude Code fits into a development toolchain: it also integrates with GitHub Actions for CI/CD and can connect to various platforms through MCP (Model Context Protocol) servers.